A Rust tool for a research lab saves files that Claude created into a results directory. The author named each saved copy after the file's own name. One morning an earlier result is gone, replaced by a newer file that happened to be called the same thing.

This follows from how saving works in the Anthropic Rust SDK's Files API. After a download, `save_to(path)` overwrites whatever is at `path`.

```rust
client.files().download(file_id).await?.save_to(path).await?;
```

In this line `file_id` identifies the file that Claude created and `path` is where it is written. The developer should choose `path` instead of using the file's own name, so that the application decides which location gets written. For the lab tool, that could mean building each path from the results directory and a run number that the tool assigns.